The Anthropic Cyber Defender Program Requirements, version 1.0 with an effective date of November 16, 2026, apply to organizations approved to offer managed services or constrained products through the Cyber Verification Program (CVP). Anthropic provides them under Section 9 of the Anthropic Cyber Defender Partner Addendum, and they supplement that Addendum. Where the two conflict, the Addendum controls, with one exception: the Program Requirements may impose additional or more specific requirements, provided these do not reduce the customer's obligations under the Addendum.